**Last I knew, the C# SDK was just for sending messages. Do I need another language to work with Managed Agents?**

You can stay in C#. The official Anthropic C# SDK supports Managed Agents, which is in beta, so its entry points sit under `client.Beta` on your `AnthropicClient`. The ones to look for are `client.Beta.Agents`, `client.Beta.Sessions` and `client.Beta.Environments`, along with related namespaces.

If you were browsing `client.Messages` for agent features, that explains why you missed them: that path is the non-beta Messages API. Start from `client.Beta.Agents` for agents, `client.Beta.Sessions` for sessions and `client.Beta.Environments` for environments.